**`x-api-key`, `Authorization` and `authorization_token` in a capture**

`x-api-key` and `Authorization` are HTTP headers that are never written into a preserved-thinking capture, a recording used to trace invalidated `thinking` blocks on models such as Claude Mythos 5.1. Only the Claude API request body and the `anthropic-beta` header are stored. `authorization_token`, an MCP server's credential, is different because it sits in the body. It is sent on replay just as the harness sent it, as the connector's tools are part of what the check compares. Capture with a test-scoped token, then rotate that token.